Greg administers cloud accounts for a regional bank's engineering group. A developer asks him which host and which credentials she needs in order to read an agent's configuration on Amazon Bedrock.

Anthropic's example request to the Get Agent (Amazon Bedrock) endpoint of the Claude API beta, which retrieves a Managed Agents agent, shows both. It goes to the regional host `https://bedrock.$AWS_REGION.amazonaws.com`. It is authenticated with AWS SigV4 request signing for the `bedrock` service, and it uses three credentials: an AWS access key ID, a secret access key and a session token. In curl, the authentication options are these:

```bash
--aws-sigv4 "aws:amz:$AWS_REGION:bedrock" \
--user "$AWS_ACCESS_KEY_ID:$AWS_SECRET_ACCESS_KEY" \
-H "x-amz-security-token: $AWS_SESSION_TOKEN"
```

Greg points out that the session token travels in the `x-amz-security-token` header, and that the same `$AWS_REGION` value appears in both the host name and the signing string.